**Failed authentication or no video in the Zoom Meeting SDK for Windows**

If authentication fails, the Zoom plugin's zoom-meeting-sdk-windows skill directs the developer to two things: the JWT token and the error codes. A different complaint, receiving no video frames at all, points to a missing step in the call order. Raw recording has to be started first, which the skill does by calling `StartRawRecording()` on the recording controller.

```cpp
recordCtrl->StartRawRecording();
```